A delete that comes back with a 400 has not always left things untouched. In the Claude API's beta External Storage endpoints, where External Storage is a bucket registered from an organization's own cloud account, deleting `draining` storage can begin an irreversible removal even though the storage was not erased by that call. Fetching the storage and checking `status.removal_started` shows whether this happened. Storage in `active` status is likewise not erased by the delete, and the message explains the next step. Both cases are reported with the error code `external_storage_in_use`.

```
GET /v1/organizations/external_storage/{external_storage_id}
```